**Q: What happens if my group stops using the Claude Team plan for scientists for a few months?**

A long gap can cost the group its discount. If a group on Anthropic's Claude Team plan for scientists has no activity for 90 days, Anthropic may return it to standard Team pricing. The stated reason is that promotional seats should go to active researchers, and the promotion is offered to a limited number of groups. Anthropic words this as something it may do, so the change is possible after 90 inactive days rather than certain. It also says that it will email the group's admin before making the change.